An escape-room hint bot has a countdown timer, and its developer wants to drop "ten minutes left, give stronger hints" into the conversation the instant the timer fires. At that moment the history might be empty, or it might end with an ordinary text reply from Claude.

Neither spot works for a mid-conversation system message, the `{"role": "system", ...}` entry that supporting Claude models accept inside `messages` (other models return a 400). The Claude API never allows it as `messages[0]`. It has to follow a user message, or an `assistant` message that ends in server-tool use. A plain text reply is neither.

The bot should hold the note until the players write again and place it right behind their message:

```python
messages = history + [
    {"role": "user", "content": "We're stuck on the safe."},
    {"role": "system", "content": "Ten minutes left - give stronger hints."},
]
```